The invocation method of an eval runner is how it calls the Claude app for each case, and the claude-api skill's build-eval workflow offers three. The runner can call the real entry point directly. It can hit the real production API or endpoint with test or mock user IDs. Or it can call a thin test-mode wrapper around the entry point that mocks production-touching dependencies. The choice goes to whichever is closest to production while still safe to run N times in a row.